**Questions and answers for the spend owner: Claude Tag and existing caps**

*A new Claude product has arrived in our Claude Enterprise deployment. Do our caps survive?*
Typically, yes. Caps carry over unchanged along with the organization boundary, groups and roles, governance posture, and visibility pieces, because all of these express the organization's objectives rather than the state of the products. Nothing guarantees this, so check them against whatever is new about the surface.

*What does that check find for Claude Tag?*
Claude Tag, which brings Claude into Slack and is in beta on the Team and Enterprise plans, bills channel usage to the organization and not to individual seats. Member caps therefore do not govern it.

*What controls channel spend, then?*
Claude Tag's own limits do. They exist at two levels, organization-wide and per channel, and admins are alerted at 75% and at 95%.

*Is all Slack usage billed that way?*
No. In direct messages and the assistant panel, Claude works with the member's own account capabilities. That usage is counted against the member's seat and its limits, and it does not draw on the Claude Tag balance.

*Could a future product change spend guidance more deeply?*
It could. The standard review for each product is three questions: who gets it, what it carries, and whether it moves risk. A genuinely new kind of product, operating somewhere current controls do not look, may add a further question. Agent surfaces are the precedent, since they added task-scoping to spend guidance.